**Running two Claude for M365 installs together**

A Claude for M365 store install and a sideloaded manifest (an install made from a manifest rather than a store listing) can run at the same time on one device. Office then shows two entries, but they share storage and have one history between them. Remove one of the two to avoid confusion.